`customer-bucket-setup.tf`, the Terraform file for a Claude Enterprise Frontier Safeguards (EFS) Amazon S3 bucket, must not be applied in a directory where an older file was applied. Its role names include a 20-character digest. If the names in your Terraform outputs lack it, as `anthropic-efs-ingest` does, the apply would delete those roles and end Anthropic's access, so leave them alone and contact Anthropic. After an apply, don't edit the bucket configuration, bucket policy, key policy, roles or role policies, other than to set `review_expiry_days`.